Say the backup has loaded into its second database and you decide that the new release of self-hosted Claude Managed Agents should keep running after all. On Docker Compose, that choice is open as long as the databases haven't been swapped by renaming. Shut things down with `docker compose down` from the old Compose directory, move to the new Compose directory, and start the new release with `docker compose up --build -d`.